`actual_intent` is the extra parameter that turns Anthropic's Python ticket classifier into an evaluation function, `classify_support_request(ticket_contents, actual_intent)`. Its value comes from the test cases and is the true category of the ticket. After Claude's predicted `intent` is extracted from the Claude API response, both strings are stripped and compared:

```python
correct = actual_intent.strip() == intent.strip()

return summary, intent, correct, usage
```

Four values come back: the summary, the predicted intent, the match result and the token usage of the call.